**I tried computing self-service deflection from the tickets that Claude classified, and the result makes no sense. What am I doing wrong?**

You're looking too late in the process. Self-service deflection rate covers the stage before routing: it's the percentage of potential tickets that self-service options resolve before they enter the routing system. Deflected cases never become tickets for Claude to classify, so they're missing from your data.

Measure it against potential tickets instead. If 500 potential tickets arise and self-service resolves 125, the rate is 25 percent. The target is 20–30 percent, and top performers reach 40 percent or higher. Higher rates indicate effective triage ahead of routing.